Reviewing a colleague's public endpoint, a security engineer asks how the server can tell a Zoom notification from a request that anyone could have posted. The webhook example in the partner-built Zoom plugin, from Anthropic's knowledge-work-plugins repository, answers with signature verification: the server recomputes a signature using the webhook secret and compares it with the one received.

```javascript
function verifyWebhookSignature(req, secret) {
  const message = `v0:${req.headers['x-zm-request-timestamp']}:${JSON.stringify(req.body)}`;
  const hashForVerify = crypto
    .createHmac('sha256', secret)
    .update(message)
    .digest('hex');
  
  const signature = `v0=${hashForVerify}`;
  return signature === req.headers['x-zm-signature'];
}
```

The message joins `v0`, the `x-zm-request-timestamp` header and the stringified body with colons. It is hashed with HMAC-SHA256, keyed by the secret, into a hex digest. That digest is prefixed with `v0=` and must equal the `x-zm-signature` header.